**Q: We only want Enterprise Data Controls on Claude Platform. I was told everyone who accepts the Enterprise Frontier Safeguards terms has to provision a storage bucket. True?**

That's not correct for your case. One set of terms covers both Enterprise Frontier Safeguards (EFS, in beta) and Enterprise Data Controls, but the paths split once the Claude Console's Programs page shows **Configure**, the sign that you have access.

A company that uses EFS moves on to the "Add cloud resources" step of the EFS setup guide. A company that uses only Enterprise Data Controls has no need for a storage bucket of its own and can go to the Enterprise Data Controls part of the EFS overview for what comes next.